**Q: I've built a few agents, and every time I wrote the same loop: call the model, run the tool, feed the result back. I assume Claude Managed Agents still needs me to write and host that part?**

No, that loop is exactly what the product takes off your hands. Claude Managed Agents runs the standard agent loop: Claude reasons, calls a tool, reads the result, and repeats until the job is done. The pattern is the same one you have been coding yourself, but it is hosted on Anthropic's infrastructure, so you neither write it nor run it. What remains with you is defining the agents, configuring their sandbox environments, and starting sessions (individual agent runs) from your application.